**Goal: given a file ID from the Claude Files API, end up with `output.txt` on local disk. TypeScript. Shortest correct code?**

It takes three statements after setup: download, convert, write.

```typescript
import Anthropic from "@anthropic-ai/sdk";
import fs from "fs";

const client = new Anthropic();

const response = await client.files.download("file_011CNha8iCJcU1wXNR6q4V8w");
const content = Buffer.from(await response.arrayBuffer());
await fs.promises.writeFile("output.txt", content);
```

`client.files.download()` returns a response object. `response.arrayBuffer()` reads the content from it, `Buffer.from()` turns that into a Node.js Buffer, and `fs.promises.writeFile()` saves the Buffer as `output.txt`. Run it on `@anthropic-ai/sdk` 0.119.0 or later, with no beta header. The Files API isn't available on Amazon Bedrock or Google Vertex AI.